A travel booking startup runs its backend on Google Cloud and is building an agent that reworks itineraries after flight cancellations. The lead developer has to tell the security team which system decides who may use the agent service. The team runs Claude Managed Agents, which is in beta, on Claude Models on Google Cloud (Anthropic managed).

On that platform, the answer is Google Cloud IAM: it controls access to Claude Managed Agents. The access review should therefore look at which IAM roles are granted in the Google Cloud project.

Two consequences belong in the same review. An IAM role applies to every workspace in the Google Cloud project, so workloads with different trust levels need separate projects. Revoking Google Cloud access also leaves running sessions and scheduled deployments going, so stopping an agent takes its own steps, beginning with a `user.interrupt` event.